**Q: The locks are in our managed settings file and our OS policy. Do developers signed in to Claude apps gateway need anything more?**

Yes, one more copy. For most keys, a Claude Code client signed in to Claude apps gateway prefers the gateway's remote managed settings to both the OS policy and the local managed settings file. Mirror three things into the gateway policy's `cli` or `code` key: the `allowManaged*Only` locks, the allowlists they govern, and the `parentSettingsBehavior: "merge"` opt-in that lets host apps pass parent settings to Claude Code. Don't remove the file from machines afterward, because clients that don't connect to the gateway still depend on it.